Someone checking the licensing terms or preparing an attribution for Anthropic's educator-focused AI Fluency course needs two details. The license is CC BY-NC-SA 4.0, and the copyright, from 2025, belongs to Rick Dakan, Joseph Feller, and Anthropic. Both details apply to the Claude Academy course titled "AI Fluency for educators".